Trimming configuration for a language-exchange chat product, a developer strips several lines from an agent's frontmatter, reapplies, and notices that one setting still has its old value. This is how `ant apply` (`ant` CLI 1.30.0 or later), which syncs Claude API resources with repository files, treats absent fields.

Removing a field from a managed file clears it on the resource only when the API allows that particular field to be cleared. When the API can't clear it, the current value stays. A field that the file never set also keeps whatever value it has now. So a line missing from the file doesn't prove the resource lacks that setting.

To inspect an update before it happens, print the field-by-field diff without changing anything:

```bash
ant apply --dry-run
```